**When a worker LLM returns nothing**

A worker LLM may come back with no content, or with only whitespace, for its subtask. In the Claude Cookbook orchestrator-workers recipe (December 19, 2024) such a result does not pass unnoticed. The Python code tests the extracted `worker_content`, warns that the worker returned no content, and stores a placeholder saying the worker failed to generate content. The recipe lists this check among its components as response validation.